An IT administrator setting up a sales team's tools needs to know where the company's saved writing rules should live so that the assistant finds them, and which folder the path is measured from.

For Tribe AI's Brand Voice plugin, the brand-voice-enforcement skill looks for this file inside the user's working folder:

```
.claude/brand-voice-guidelines.md
```

The skill tells Claude to resolve that path relative to the user's working folder and warns against using a relative path from the agent's current working directory. The reason is specific to Claude Cowork: there the agent runs from a plugin cache directory, not from the user's project, so a path taken from the current directory would start in the wrong place.

One condition matters for the administrator. If no working folder is set, the skill skips this lookup and moves on to asking the user for guidelines.